An agency developer, Oluwaseun, has access to error tracking for a dozen clients, many with similar project names. He worries that an automated setup will pick the wrong client and report on someone else's bugs.

The guided setup of the Sentry triage quickstart for Claude Managed Agents, started with `./start.sh` in `managed-agents/sentry`, guards against that. It installs Sentry's Agent Plugin for Claude Code, which gives the setup conversation an authenticated Sentry MCP connection. With it, Claude can list Oluwaseun's organizations and projects and confirm the target with him instead of guessing.

The connection has to be signed in first. If Claude reports the plugin's `sentry` server as unauthenticated, he runs this command inside Claude Code and signs in:

```
/mcp
```

That sign-in is the first of the setup's two browser authorizations.